**I'm nervous about updating a workspace's rate limits over the Claude API. If I send only one limit, do the others I configured earlier get wiped? Should I read everything first and send the full list back?**

No, they stay as they are, and resending the full list isn't necessary. Set Workspace Rate Limits (`POST /v1/organizations/workspaces/{workspace_id}/rate_limits/{rate_limit_id}`, in the beta organization API) performs a partial update. Only the limiter types you name in the `limits` array change, and any type you leave out keeps its current value.

It follows that omitting a type does not remove its override. To remove one, include that type with `"value": null`.